`Anthropic::BaseTool` is the class a tool for Claude inherits from in the Anthropic Ruby SDK. The subclass names its input class with `input_schema` and implements `call`, which reads fields from the input it receives. That input class subclasses `Anthropic::BaseModel` and declares fields with `required`; `Anthropic::InputSchema::EnumOf` lists the allowed values for a field.

```ruby
class CalculatorInput < Anthropic::BaseModel
  required :lhs, Float
  required :rhs, Float
  required :operator, Anthropic::InputSchema::EnumOf[:+, :-, :*, :/]
end

class Calculator < Anthropic::BaseTool
  input_schema CalculatorInput

  def call(expr)
    case expr.operator
    when :+ then expr.lhs + expr.rhs
    when :- then expr.lhs - expr.rhs
    when :* then expr.lhs * expr.rhs
    when :/ then expr.lhs / expr.rhs
    else raise ArgumentError, "Unsupported operator: #{expr.operator}"
    end
  end
end
```